**Q: We named our gateway's Claude models things like `team-fast` and `team-deep`. Claude Code doesn't list them after discovery. Are we stuck?**

No, developers can add them by hand. Gateway model discovery, Claude Code's startup query to `/v1/models`, keeps only entries whose `id` contains `claude` or `anthropic`, matched case-insensitively. Aliases like yours contain neither word, so discovery ignores them even though a Claude model sits behind each one. For aliases that miss the filter, developers can add them manually using Claude Code's model configuration variables. If you control the gateway's naming, an `id` that includes `claude` or `anthropic` anywhere passes the filter on v2.1.223 or later; earlier versions required the `id` to begin with one of those words.